**`isSupportMultipleVideos()`**

`isSupportMultipleVideos()` is a check on the media stream of the Zoom Video SDK for Web, used to see whether gallery view is possible. The Zoom plugin for Claude says an app should degrade gracefully when the result is false, and it names mobile Safari and lower-end devices as cases where that happens. The stream comes from `client.getMediaStream()`, which works only after joining.

```javascript
const stream = client.getMediaStream();
const multipleVideosSupported = stream.isSupportMultipleVideos();
```